**First day in a repository with Claude Code**

Someone working in a repository for the first time needs to know where the entry point is, how the code is structured and what to read first. Claude Code answers with a guided walkthrough of the project's structure when asked, "give me a tour of this codebase — where's the entry point, how is it structured, what should I read first". It keeps the project context loaded until the session ends. Before the tour request comes one step: run the command that scans the project and writes `CLAUDE.md`, which is `/init`.